tiktok-ads-auction-budget is a skill in the TikTok Ads Optimizer - Automations.app plugin, which is listed in the Claude marketplace. It reviews four things about TikTok advertising: spend pacing, bids, learning status and marginal cost. The review comes first, and only afterward does the skill propose budget changes. Like the plugin's other agent skills, 11 in total, it is read-only.